**Consistent endpoints without repeating yourself**

Marcus maintains a web service with three other contributors. Each time someone asks Claude Code for a new endpoint, they retype the team's rules about naming and error formats, and the wording drifts from person to person.

A Claude Code skill with reference content, meaning knowledge Claude applies to the current work, holds those rules in one place. The `SKILL.md` file needs only a name, a description and a short Markdown list:

```yaml
---
name: api-conventions
description: API design patterns for this codebase
---

When writing API endpoints:
- Use RESTful naming conventions
- Return consistent error formats
- Include request validation
```

The `description` tells Claude when to use the skill. The body lists conventions and has no sequence of steps. Because reference content runs inline, Claude can use these three rules alongside the conversation about the endpoint being written.